**Q: How much engineering work did it take Gamma to get Claude into its product?**

Very little, by the account of Jon Noronha, co-founder of the AI-powered presentation platform. In Anthropic's customer story on Gamma he says, "Implementing Claude took a couple days and about ten lines of code." Gamma was already using other large language models in its AI generation flow, and it brought Claude in to test Claude 3 Haiku against that existing solution. The time and code figures describe Gamma's own implementation as Noronha reported it.